Kofi inherited a repository whose workflows still use an early, pre-1.0 release of an AI assistant for pull requests. He would like to move to the current major release but fears that he will have to rebuild everything.

The workflows use a v0.x release of Claude Code Action, and the project documents the upgrade. According to the claude-code-action README, v1.0 "simplifies configuration while maintaining compatibility with most existing setups." The word "most" matters, because the README does not promise compatibility with every setup. The README points to its Migration Guide, which gives step-by-step instructions for updating workflows from v0.x to v1.0. Kofi's path is to open that guide and follow its steps for his workflow files.